**How do I find out that my credential works before relying on the agent?**

*Claude Managed Agents. I don't want to assume a token is good just because my agent config mentions the service.*

Configuring the agent only flags that a credential will be needed, so nothing has used it at that stage. In the onboarding flow, the credential takes effect at session setup, where a session is one run of the agent. Two things happen there. The credential binds in the `sessions.create()` call, and a smoke test then exercises it.

That smoke test is the check you're after. Session setup is also the one point in onboarding where credentials are collected, so collecting, binding and exercising all sit in the same step.